The "MULTI-PAGE OPTION" of the canvas-design skill, in Anthropic's anthropics/skills repository, applies when additional pages are requested. It tells Claude to create more pages along the same lines as the design philosophy, the aesthetic statement written at the start of the work, while making them distinctly different as well. Claude is to bundle those pages in the same .pdf or deliver them as many .png files.